`disableSshSavedPasswords`, set to the JSON boolean `true`, stops Claude Desktop from offering to remember SSH passwords and from using saved ones when it connects. Turning it on doesn't delete passwords that were already saved. The key is read from managed settings only and requires Claude Desktop v1.49585.0 or later. With server-managed settings, it must be set both there and on the computer.

```json
{ "disableSshSavedPasswords": true }
```